So that documentation gaps would be logged as findings rather than answered as questions, the author of the Claude Code Migration Kit was firewalled while a non-engineer ran a migration from the kit's docs alone. This cold-start condition applied to a C to Rust port done in Claude Code on a developer workstation on 2026-06-11. The code being moved was tinyexpr, a ~730-line expression parser under the zlib license whose core relies heavily on function pointers, and the exercise is recorded as Run 2.